Nested comment threads tempt a developer to let a `reply` property reuse the entire schema. With Claude Fable 5.2 the API takes such a schema without complaint, yet `reply` comes back empty or invalid and nothing signals an error, because Claude can't nest a value at that spot. The cause is `"$ref": "#"`, a reference to the root schema, placed outside `$defs` and `definitions`. Structured outputs behaves this way on Claude 5.5 and earlier models, including Claude Mythos Preview.